**Zoom MCP protected-resource metadata**

OAuth protected-resource metadata is how Zoom's hosted Model Context Protocol (MCP) surfaces advertise the scopes they support. For the Zoom MCP server, the zoom-mcp skill in the Zoom plugin for Claude reports that the metadata currently exposes seven scopes:

- `ai_companion:read:search`
- `meeting:read:assets`
- `meeting:read:search`
- `cloud_recording:read:content`
- `cloud_recording:read:list_user_recordings`
- `docs:write:import`
- `docs:read:export`